**What a passing single sign-on control looks like**

An organization with single sign-on turned on, as recommended, can see a control entry with these values (the `attestation` object is omitted here):

```json
{
  "id": "sso_enabled",
  "current_value": "On",
  "desired_state": "On",
  "display_name": "Single sign-on (SSO)",
  "rating": "passed",
  "section": "identity_access",
  "setting_name": "sso_enabled",
  "status": "passed"
}
```

Such an entry belongs to the `controls` array, which sits alongside `comments_status`, `evaluated_at`, `organization_id` and a `type` of `"security_posture"`. Together those fields make up the 200 response of the Claude Compliance API security posture endpoint, `GET /v1/compliance/organizations/{organization_id}/security_posture`.